**Briefing: preparing Vulnerability Management for higher report volume**

*Subject.* The second recommendation in Anthropic's post "Preparing your security program for AI-accelerated offense" is to prepare to handle a much higher volume of vulnerability reports.

*Anthropic's expectation.* Over approximately the next two years from the time of the post, the processes used to receive, prioritize and fix vulnerabilities will be under far more pressure. This applies to an organization's own code and to the software it buys from vendors. The Vulnerability Management process should plan for many more patches, both from vendors and from upstream.

*Scale to plan for.* Anthropic advises planning for an order-of-magnitude increase in finding volume, with intake, triage and remediation tracking all keeping pace. It warns that a team whose security meetings are still built around a spreadsheet and a weekly meeting is unlikely to keep up. Some amount of automation is worth considering, with humans in the loop.

*Open-source exposure.* According to Anthropic, most software supply chains are mostly open source, yet most open-source projects carry no service-level agreement or commitment to keep security high. It recommends checking dependencies and points to OpenSSF Scorecard, a tool that runs in continuous integration and automatically scores each dependency on signals such as maintainer activity, signed releases, fuzzing coverage and branch protection. The scores help a team spot unmaintained packages.

*Fit with current reporting.* Anthropic says much of the post's advice is already part of the existing security consensus, and that it prioritized the items by which controls it has seen hold and which it has seen degrade. For organizations that report against SOC 2 and ISO 27001, it says the recommendations map directly onto controls already being tracked.